Finishing a task with less work can offset much of a higher token price on the Claude API. Anthropic's SWE-bench Pro subset gives an example. One model ran at its default effort level, and another model, priced at double for each token type with cache reads included, ran at `low` effort. Their solve rates differed by no more than run-to-run noise, and the pricier model added about 7% to the cost per solved task. The default-effort model was Claude Sonnet 5.5, and the one at `low` was Claude Opus 5.5.